When a request to attach a Claude Tag Bundle to Slack fails with HTTP 403, the status alone does not separate the cases, so look at `error.details.error_code` in the response body. The possible values there include `organization_level_scoped_api_key_required`, `compliance_configuration_restricted`, `claude_tag_writes_not_enabled` and `api_key_scope_missing`. Those four codes are the ones listed for the Claude API's beta Attach Bundle endpoint, in addition to the general HTTP errors.